`hipaa_compliance_enabled` (admin setting "HIPAA configuration") reports whether an organization has the HIPAA configuration, and the Compliance API's `GET /v1/compliance/organizations/{organization_id}/settings` always includes it. Two more Booleans are reported for Claude Enterprise organizations. `hipaa_claude_code_cowork_restrictions_enabled` says whether the configuration also applies to Claude Code and Cowork in local mode. `hipaa_full_configuration_enabled` (admin setting "Unified HIPAA configuration") says whether it also applies to unified Claude, Claude Code cloud sessions and other cloud features, and it is false while zero data retention applies to Claude Code.